A QA tester named Felix has been chatting with Claude in the same long thread since morning about a broken checkout page. At noon an admin announced that Vercel was now hooked up, and a coworker who opened a fresh thread had it available straight away. Felix wonders whether he must abandon his thread and retype all the context.

He can stay where he is. In Claude Tag, new threads pick up a newly added connector, such as the Vercel connector, on their own. In an existing thread, the user asks Claude to use the service by name. Felix writes something like this:

```text
@Claude use Vercel to check the status of the latest deployment.
```

This works in a channel where the Vercel connector is on, which is where Claude can check deployment status and logs.